**Why doesn't MCP demand conformance tests before a proposal gets accepted? Waiting until the end seems late to me.**

SEP-2484 (created 2026-03-27) deliberately put the Model Context Protocol's test requirement on the move from `Accepted` to `Final`. A gate at `Accepted` would force people to write tests before Core Maintainers have agreed that the feature belongs in the specification, and that effort would be wasted whenever a SEP is rejected.

At the `Final` gate, the SEP already has consensus and what remains is implementation work. The reference implementation requirement sits at that same point, so the conformance test joins an existing checkpoint. The rule covers Standards Track SEPs that change observable protocol behavior. Process SEPs, Informational SEPs and Standards Track SEPs with no observable behavior are exempt.